**Recovering tool calls after a client restart in Claude Managed Agents**

After a dropped stream or a restart, a client must find every call that awaits it without repeating any. Relying on the most recent idle misses some in Claude Managed Agents sessions with async tools, where calls can be pending during `running`. Remembered event IDs guard against double starts, but a restart wipes memory, so your own record has to be checked before starting anything. Calls in that record get their result when it's available, or an error result saying the outcome is unknown when the work is gone. The calls themselves, answered ones included, come from the history: `client.beta.sessions.events.list` in the Python SDK.